**Closed the `/btw` answer too fast. Can I get it back?**

Run the command again in Claude Code with no question after it:

```
/btw
```

The terminal overlay that displays side-question answers reopens on your most recent exchange, so you don't have to retype the question.

The overlay also gives you a view of what you asked before. Above the current answer, it shows your five newest earlier side questions as a dimmed list. If you've asked more than that, it adds a count of the older ones rather than listing them all.